Marcus, a developer on an internal tools team at a Claude Enterprise company, is building a small admin form with two dropdowns: which Plugin, and who the change applies to. He needs to turn those choices into a URL.

The Set Plugin Installation Setting endpoint of the Claude Plugins API takes both choices as path parameters:

```
POST /v1/organizations/plugins/{plugin_id}/installation_settings/{target}
```

`plugin_id` is the ID of the Plugin and starts with `plugin_`. `target` says whose setting is written. The literal word `organization` writes the Plugin's organization-wide setting, while an RBAC Group's ID, which starts with `rbac_group_`, writes that group's own setting. Marcus maps his "Everyone" option to `organization` and each group option to the group's ID. His form should warn that writing `organization` stops the Plugin from inheriting its marketplace's default. The API is unavailable with HIPAA readiness enabled.